A Claude Managed Agents session (beta) does not have to be restarted to change where a vault's environment variable secret is substituted. Once credentials are re-resolved, as happens after a secret rotation, later outbound requests use the new locations. Only the field being changed needs to be sent, because the update merges with the stored values one field at a time. To turn on substitution in the request body while keeping the header setting, update the credential's `injection_location`:

```json
{"injection_location": {"body": true}}
```